**Q: I'm new to running self-hosted Managed Agents. I changed some settings for risk detection emails and something is off. Where do the errors show up, and is saving the fix enough?**

Look in the server log, which is where a self-hosted Claude Managed Agents server reports settings errors. On Docker Compose, read it with:

```bash
docker compose logs migrate cma-server
```

On Kubernetes, use:

```bash
kubectl -n cma-server logs -l anthropic.com/role=server --tail=-1 --prefix
```

The `check-mail` command is a second place to look, because it also prints the errors that concern mail settings. Saving the fix is only the first step. Once you have corrected a settings error, restart the server. Search the log before any restart, so that you know which message you are fixing.